**`--raw-output` versus `--format raw`**

`--raw-output` and `--format raw` are different options of `ant`, the Claude API's command-line tool, despite their similar names. `--raw-output` strips the JSON quotes from string results, the way `jq -r` does. `--format raw` prints the raw JSON bytes of the response body and does not auto-paginate. On list endpoints, `--format raw` also changes what the `--transform` flag (a GJSON path that reshapes the response) runs against: it applies to the pagination envelope instead of to each item.